A travel agency moves its prompt-approval server to a new domain and updates the address in claude.ai. The new server then turns calls away because the credential its gateway expects is missing, although nobody edited the headers.

The cause is a safeguard in Inference hooks, the Claude Enterprise feature that requests allow or deny verdicts from an organization's AI security server. Custom request headers are static headers sent with each verdict request to authenticate the caller. Whenever the endpoint URL changes, all of their stored values are cleared, which keeps saved credentials from going to a new destination. The fix is to open the endpoint dialog box with **Edit**, enter each header value again, and click **Save**. Stored values are never displayed after saving, so the developer needs her own copy ready before changing the URL.